**No build step: how the legal plugins are put together**

Markdown and JSON are the only formats involved, and nothing has to be built, the Claude for Legal README says. A command like `/litigation-legal:claim-chart`, `/commercial-legal:review` or `/privacy-legal:dsar-response` invokes a skill defined in `<plugin>/skills/<skill>/SKILL.md`, and skills are also used automatically whenever they fit the task. Skills are packaged with hooks, agents and a template practice profile into one directory per practice area, `<plugin>/`. That self-contained bundle is what Claude for Legal calls a plugin.